Reliable knowledge cutoff is the term for the date through which a Claude model's knowledge is most extensive and reliable. Five models divide into two groups:

- June 2026: Claude Mythos 5.1, Claude Fable 5.2, Claude Haiku 5.5
- October 2026: Claude Opus 5.6, Claude Sonnet 5.6

Moving from Claude Mythos 5.1 to Claude Fable 5.2 therefore leaves this date unchanged.